Twenty points is the maximum that an Anthropic Cookbook notebook can earn in an audit. Five of them are for Narrative Quality, five for Code Quality, five for Technical Accuracy, and the remaining five for Actionability & Understanding. This scale of four dimensions, each marked out of 5 and summed to a score out of 20, belongs to the cookbook-audit skill, found at `.claude/skills/cookbook-audit/SKILL.md` in the anthropics/claude-cookbooks GitHub repository.